**I'm new to Anthropic's Compliance API. When someone adds a CMEK key, can I see which cloud it lives in and whether it's tied to a particular user?**

Yes, both details are on the `org_external_key_created` activity, which the feed at `GET /v1/compliance/activities` records when a CMEK external key config is created. Its `provider` field names the KMS provider that backs the key, and the value is one of `"aws"`, `"azure"`, `"gcp"` or `"unspecified"`.

For the user binding, look at `user_profile_id`. This optional field holds the tagged ID of the user profile the key is bound to, and it is null when the key is not bound to a profile. The same activity identifies the new config through `external_key_id`.